**Pointing an agent at one server behind a tunnel**

Choosing a tunnel for a Claude Managed Agents agent does not yet identify which private Model Context Protocol (MCP) server to use. With MCP tunnels on Claude Platform (research preview), the Claude Console asks for two more inputs. The name your proxy maps to the intended server goes in **Subdomain**, and the path that server expects goes in **Path**. To confirm the exact URL these produce, read the line labeled **Resolves to**.